A podcast-notes service written in Go has to send the Claude API a body field in a shape that the typed request struct doesn't allow. The developer is about to drop the SDK for that one call and build the HTTP request herself.

Request structs in the Anthropic Go SDK have a `.SetExtraFields(map[string]any)` method that sends non-conforming fields in the request body. When an extra field's key matches a struct field, the extra field overwrites it. In this illustration, `p` is a request struct whose `x` is typed as an integer:

```go
p.SetExtraFields(map[string]any{
	"x": 0.01, // send "x" as a float instead of int
})
```

For security reasons, `SetExtraFields` should only be used with trusted data. She builds the map from values in her own code and doesn't pass in keys or values submitted by the app's users.